Older riders on Lyft can get a simplified app, high-touch onboarding from trained agents and a direct phone line to dedicated human support. The service that offers these is Lyft Silver. Anthropic's case study on Lyft says this level of one-on-one service would not have been possible at the previous support volume, when routine tickets would have absorbed the resources. Lyft put savings from using Claude into programs of this kind.